**Can my Admin API key list federation issuers?**

*I assumed an Admin API key covers everything organization-level in the Claude API. I'm planning to use mine for `GET /v1/organizations/federation_issuers`. Any reason not to?*

It won't work for this one. The List Federation Issuers endpoint, part of the Claude API's beta organization endpoints, does not accept Admin API keys. It requires an OAuth access token that has the `org:admin` scope.

There are two ways to get such a token. One is to log in and request the scope:

```bash
ant auth login --scope org:admin
```

The other is to obtain it through a workload identity federation rule. Whichever route you take, the token needs the `org:admin` scope, and you send it as the bearer credential in the `Authorization` header.